An automated job that has to invite, promote, change or remove admins in a Claude Console organization using an API key depends on up to two conditions in the Admin API. First, an admin must have enabled the exception that lets API keys perform sensitive actions, which is **Allow API keys to perform sensitive actions** on the Console's Security page. Second, if the key is a personal key or service account key, its linked account needs to be an admin.